**Q: I've been reviewing the ELA rules in `k12-lesson-differentiation`, and I think even the below-level handout has to close with a reflection question. Correct?**

Correct. Rule R5 in Anthropic's skill requires each student material to end with one open-ended or reflective prompt, present on all three tiers, and it says this is not optional for any tier. Two sample prompts are "What do you think the author's main purpose was? Use evidence from the text." and "What was the hardest part of your writing? What would you change?"

The prompt is stored as `shared.reflect_prompt`. It must also be named in each tier's **Worksheet tasks** line in the teacher plan, because R5 treats a printed task that the plan never mentions as a failure.